**Q: I'm new to using AI in my files and a bit nervous. How will I know what Claude changed in a doc, spreadsheet or deck before it sticks?**

Claude for Google Workspace, an add-on in beta, lets you review edits before you accept them, and each app shows them in its own way. In Google Docs you see suggested edits. In Google Sheets you see highlighted cells. In Google Slides you see the new slides. After looking them over, you can accept any change or edit it yourself. If Claude works on a budget spreadsheet, for instance, the highlighted cells are what you inspect before accepting.